Two kinds of text that come with an MCP tool each get their own lesson on Claude Academy: the description of the tool, and the error messages for the tool. Descriptions are taught first and error messages second. A learner looking for either topic should open the course "Build an MCP server", where the pair of lessons is grouped under the heading "Write tool descriptions and error messages".